A product manager at a travel agency is deciding whether to fund an extra step in the company's document assistant, one where Claude sorts search hits before answering. She wants a measured result to bring to the planning meeting.

That step is reranking, Level 3 of the Claude Cookbook guide "Retrieval augmented generation" (July 2, 2024). For its recorded run, the guide's Level 3 write-up reported that accuracy rose from 78% in the previous system to 85% once Claude reranked the retrieved documents. The run used Claude 3 Haiku to generate answers, Claude 3.5 Sonnet as the judge and the Claude Documentation as the knowledge base.

Absolute values are expected to differ when the evaluation is re-run on current models, so she should quote the figures with those two model names attached. A full re-run can take a while and may hit rate limits, depending on usage tier.